The `oncall-setup` skill in Anthropic's oncall-kit repository recommends a shadow period for the alert-watch routine during Phase 4 (Install). In shadow, diagnoses post to a review channel or thread and are graded daily. The handoff, a read-only weekly report, skips this and goes live immediately. Shadow exits on "evidence, not the calendar": promotion to live follows the shadow-exit bar in `eval/replay.md`, which also covers the quiet-channel case, where too few alerts means extending shadow, not promoting.